**Flat fonts and washed-out colors**

Tomás, a freelance illustrator, finds that his portfolio draft uses a plain default font and five colors in equal amounts, so nothing stands out. The frontend-design skill, an example set of custom instructions for Claude in Anthropic's November 19, 2025 article "How to create Skills: Key steps, limitations, and examples", gives rules for both problems.

For typography, the skill directs Claude away from generic fonts like Arial and Inter and toward distinctive, characterful choices. It asks for a pairing of a distinctive display font with a refined body font.

For color and theme, it asks Claude to commit to a cohesive aesthetic and to use CSS variables for consistency. The skill's position is that dominant colors with sharp accents outperform timid, evenly distributed palettes. For Tomás, that means letting some colors lead and reserving others for accents.